Midway through a drug study, a clinical operations lead hears that a safety finding might mean changing who can enroll or what participants are told before they agree to join. She asks which groups can weigh in. One is the safety assessment committee, the group a sponsor chooses to review safety information across a development program for Investigational New Drug (IND) safety reporting. The FDA Draft Guidance for Industry "Safety Assessment for IND Safety Reporting," quoted in the protocol template of Anthropic's clinical-trial-protocol skill (anthropics/healthcare repository), says this committee can also participate in decisions about whether the conduct of the study should be revised. Its examples are changing eligibility criteria and revising informed consent. The committee may do this together with other parties, such as steering committees or data monitoring committees (DMCs).